**Q: LiteLLM gateway, Claude Office add-ins, Vertex AI backend. Config?**

A: Use the `vertex_ai/` prefix on the model, then name your Google Cloud project and location. This example `config.yaml` sends Claude for Microsoft 365 add-in requests through LiteLLM to Claude Opus 4.7 on Google Cloud Vertex AI:

```yaml
model_list:
  - model_name: claude-opus-4-7
    litellm_params:
      model: vertex_ai/claude-opus-4-7
      vertex_project: your-gcp-project-id
      vertex_location: us-east5

litellm_settings:
  drop_params: true

general_settings:
  master_key: os.environ/LITELLM_MASTER_KEY
```

Replace `your-gcp-project-id` with your own project ID; the example location is `us-east5`. The `LITELLM_MASTER_KEY` environment variable must be set before the proxy starts, since a proxy with no master key accepts every request without authentication. LiteLLM is third-party software that Anthropic does not endorse, maintain or audit, and its PyPI versions 1.82.7, 1.82.8 and 1.107.0 contained credential-stealing malware.